**My script has been re-reading a plugin version for ages and every scanned version still says `scan_unavailable`. How long should it keep looping?**

Pick your own cutoff, such as 1 hour. That `reason` on an `errored` content scan in the Plugins API means the scan could not run or its result is unavailable at the moment, and the re-checking should not continue indefinitely.

At the cutoff, look at the plugin's history. If none of its versions has ever had a scan result of `pass` or `warn`, get a new scan then. You can do that by uploading the same files as a new version (for an organization-owned plugin in a `manual` marketplace) or through a retry in claude.ai, if offered. If some version did pass or warn earlier, stop for now and try again later.